The compiler enforces dependencies at the level of the partition, meaning the target's crates, packages or modules, and that partition can contain cycles even when the file graph is clean. Checking files alone is therefore not enough before a migration. The fix is to collapse the graph onto those boundaries and search for cycles a second time, a step required by `prompts/01-dependency-map.md` in the Claude Code Migration Kit.